When commands starting with `/ralph-loop:` are missing in Claude Code, the fix is one shell command that installs the plugin from the official `claude-plugins-official` marketplace:

```bash
claude plugin install ralph-loop@claude-plugins-official
```

This situation concerns people who got the plugin from the deprecated `claude-code-plugins` marketplace under its earlier name. What is now `ralph-loop` used to be called `ralph-wiggum`.